"Are we still on something the vendor will help us with?" asks the product manager of a wedding-planning marketplace during quarterly planning, about the software that links Claude to the company's tools. The developer can answer from one rule. For MCP tunnels in Claude Enterprise, Anthropic supports Helm chart 3.0.0 and later, and it also supports the images of those releases, meaning the proxy image and tunnel client image that each release ships. To compare, the developer checks an install made with `helm`:

```bash
helm list -n mcp-tunnel
```

A chart version of `3.0.0` or higher is inside the supported range. On Docker Compose, the image digests in the deployment directory's `.env` file reveal the release. The minimum can move later, but Anthropic gives notice before it raises it.